A security tools developer at a manufacturer has built a browser extension that warns staff before they paste test strings flagged by the company's content scanner into Claude. It has to be installed on every laptop, and it misses the CLI entirely.

Inference hooks, available to Claude Enterprise organizations, move that check onto Anthropic's servers with nothing to install on devices. Anthropic sends the conversation transcript to an AI security server, an HTTPS service that the organization or its vendor operates. That server forwards the transcript to a data loss prevention (DLP) scanner and denies prompts that carry regulated or classified material. DLP is the most common deployment.

File checks, which are in beta and cover only some claude.ai uploads, add another option. With **Check files** on, the server can allow or deny a file by its Microsoft Purview sensitivity labels (MIP labels) while **Send file content** stays off.